**Network hosts for the remote Microsoft 365 connector**

`login.microsoftonline.com` and `microsoft365.mcp.claude.com` are the two hosts that Claude Desktop on 3P must reach over outbound HTTPS to use the remote Microsoft 365 connector, the connector that Anthropic hosts. They come in addition to Claude Desktop's base egress hosts. The first handles Microsoft Entra sign-in. The second is the connector service, and an organization whose deployment has a different hostname substitutes that hostname. `graph.microsoft.com` is not on the device list, because the connector service calls Microsoft Graph from Anthropic's infrastructure.